A recruiting firm is about to make its interview-notes plugin mandatory for all staff, and the developer drafting the rollout script wonders whether the early testers' group setting can simply stay in place.

It should be removed. In the Claude Enterprise Plugins API, a group's installation setting on an organization-owned plugin replaces the organization-wide value for that group's members; the two do not add up. If the organization-wide value is `required` (installed, not removable) and the Pilot group holds `available` (installable on request), Pilot members get `available`.

The script makes two calls in this order, with an Enterprise Admin API key (`write:plugins` is accepted):

1. Set the organization-wide value with `POST /v1/organizations/plugins/{plugin_id}/installation_settings/{target}`.
2. Remove the Pilot group's setting with `DELETE /v1/organizations/plugins/{plugin_id}/installation_settings/{target}`.

Pilot members in no other group holding a setting then get `required`.